# Worked example: answering finance's questions about Claude Tag spend

An Owner at a company on the Enterprise plan is about to launch Claude Tag, which puts Claude in the company's Slack channels. Finance sends four questions.

**"How does this get funded?"** The Owner buys usage credits during setup. An organization that doesn't see that step sets the monthly limit at launch instead. After launching, the Owner opens the Usage page and sets a limit on the pilot channel, along with the organization spend limit if it wasn't set at launch.

**"Can each employee have a cap?"** No. Limits exist per organization and per channel, and work in channels and group direct messages (DMs) bills to the organization's balance. Per-user caps are among the controls Claude Tag doesn't offer, as are third-party deployment, renaming the app, and session-length enforcement. One-to-one DMs from people who haven't connected a Claude account are the exception, since they carry a built-in per-person limit.

**"Can we still charge costs back to individuals?"** Yes, because the company is on Enterprise. The Owner pulls per-user rows from the Analytics API's cost endpoint, grouped by `claude_tag_user_id`.

**"The Usage page says $0.00 for a busy channel. Is that wrong?"** The Usage page, which holds spend by channel and the per-channel limits, reports promotional-credit usage as $0.00. The Analytics page shows spend by channel read-only and includes that usage, in its List price column.

Finance then asks for a list of all channels involved. The Owner uses the Channels tab under Claude's access, where every channel Claude Tag has been added to appears automatically, whether it has spent anything or not.